**When a lower-ranked Claude Code policy is selected over a higher one**

An administrator may see a managed settings file in force even though server-managed settings or an MDM policy rank above it. This can happen if the higher source offers nothing usable: every policy key in it is invalid or is set to `{}`, or, for server-managed settings, every key is one Claude Code doesn't recognize. In those cases Claude Code can pass over the highest-ranked source that delivers a policy key, which it checks first. This fall-through belongs to the default `"first-wins"` value of `managedSourcesBehavior`.